**OK, the claim matching part of my Google Cloud federation rule is done. What other fields go in the rule body for the Admin API?**

Anthropic's example Workload Identity Federation rule for Google Cloud sets six fields besides `match`: a name, the issuer ID, the target Anthropic service account, a workspace, an OAuth scope and a token lifetime.

```json
{
  "name": "gcp-inference-worker",
  "issuer_id": "fdis_...",
  "match": {
    "audience": "https://api.anthropic.com",
    "claims": {
      "sub": "104892101234567890123",
      "email": "inference-worker@my-project.iam.gserviceaccount.com"
    }
  },
  "target": {
    "type": "service_account",
    "service_account_id": "svac_..."
  },
  "workspace_id": "wrkspc_...",
  "oauth_scope": "workspace:developer",
  "token_lifetime_seconds": 600
}
```

The example's scope is `workspace:developer` and its lifetime is 600 seconds. Replace the `fdis_...`, `svac_...` and `wrkspc_...` placeholders with your own IDs. The same values apply in the Claude Console wizard.